**Experienced Java dev, new to Claude. How do an annotated class and a lambda become a tool the SDK runs by itself?**

`BetaRunnableTool.of` joins them. In Anthropic's Java SDK, the class describes the tool's input through `@JsonClassDescription` and `@JsonPropertyDescription`, and the lambda does the work. Register the tool with `.addTool(...)` and pass the params to the beta tool runner, which returns a `BetaToolRunner` that iterates `BetaMessage` objects:

```java
@JsonClassDescription("Search documents for relevant information")
static class SearchDocuments {
    @JsonPropertyDescription("Search query")
    public String query;
}

BetaRunnableTool searchDocuments = BetaRunnableTool.of(SearchDocuments.class, input ->
    BetaToolResultBlockParam.Content.ofBlocks(List.of(
        BetaToolResultBlockParam.Content.Block.ofText(
            BetaTextBlockParam.builder().text("...").build()))));

void main() {
    AnthropicClient client = AnthropicOkHttpClient.fromEnv();

    BetaToolRunner runner = client.beta()
        .messages()
        .toolRunner(MessageCreateParams.builder()
            .model(Model.CLAUDE_OPUS_5_6)
            .maxTokens(1024)
            .addUserMessage("Search for information about the climate of San Francisco")
            .addTool(searchDocuments)
            .build());

    for (BetaMessage message : runner) {
        IO.println(message);
    }
}
```